Max and Ultra are two Claude plans that include Claude Cowork, where Claude completes multi-step tasks in a user's chosen files and tools. Max is priced at $100 per month, and Anthropic positions it for everyday use on longer, more complex tasks. Ultra costs $200 per month and includes even more Cowork; Anthropic calls it best for power users who hand off work throughout the day. Usage limits apply to both, the prices leave out applicable tax, and prices and plans are subject to change at Anthropic's discretion.